On Claude Platform on AWS, the user profile fields `enforcement_status` and `enforcement_actions` report Anthropic's enforcement actions (restrictions and bans on an end customer's profile) only some of the time. An open action can show up in them. It's also possible for the profile to read `unrestricted`, with an empty `enforcement_actions` list, while an action is open. Don't rely on these fields to report actions on that platform.